**What a role does not decide about Security posture in claude.ai**

Roles on the Security posture page govern actions: seeing the page, attesting on it, clearing an attestation, and turning the page off and on. Three other matters are independent of role, and they are easy to misattribute.

**Which comments are displayed.** An attestation can carry a comment, and the page shows the same comments to every member who can see it. **Can view** and **Can manage**, the two settings in a custom role's **Security posture** row, both reveal every comment that an Owner is shown. Comments saved by other members are included, as are comments saved before the member received access. So are the comments that the page calls "reasons", which are comments on an accepted risk for an automatic control or an information-only control. Granting even **Can view** grants reading access to all of these.

**Whether a save is refused.** The page can decline to save an attestation because of the comment attached to it. Role plays no part in that refusal. Handing the refused attestation to an Owner to save with the same comment gains nothing, since the refusals apply to Owners too.

**How the Compliance API answers.** When the Compliance API handles a call, it does not check any member's access to the page. The state of the page does reach the API, however: for as long as the page is turned off, the Compliance API's Security posture endpoint returns 404 for that organization. An **Owner**, a **Primary owner**, or a member whose custom role has **Owner access** controls that state.